**Telling which document a citation points to**

When several documents go to Claude with the citations feature enabled, such as on Google Cloud's Vertex AI, an application needs to match each reference to the right one. Every citation says which of the provided documents was used, and it also repeats the name the developer gave that document. The first value is in `document_index`, and the developer-assigned name is in `document_title`.